**Cowork project for quarterly call themes**

A Claude Cowork project can be created from the working folder, meaning the folder on the user's machine that holds call transcripts and related files. Doing so keeps three things attached: the theme taxonomy, the instructions and memory. Creating the project is recommended when the transcript theme analysis is run every quarter.